**How `download_completed` relates to `download_started` (Claude Messages API)**

`download_completed` is a `state_changes` entry on a `browser_state` block that reports a file download finishing during a browser toolset call. It reuses the `download_id` from that download's `download_started` entry. There is one exception: when the download finished during the same call that started it, `download_completed` appears with no prior `download_started`. Each result may hold at most one state change per `download_id`. The entries below come from two separate results:

```json
{"type": "download_started", "download_id": "d1", "url": "https://example.com/data.csv"}
```

```json
{"type": "download_completed", "download_id": "d1", "url": "https://example.com/data.csv"}
```